**Is sending a test request the only way to learn whether a Claude model takes the web search tool?**

*Our gateway routes across many models and I'd prefer not to probe each one.*

No probing is necessary. The Models API reports this capability for each model, so you can look it up before building the Messages API request. The value to read is:

```
capabilities.server_tools.web_search.supported
```

It tells you whether that model accepts web search, the tool that gives Claude real-time web content with cited sources. A gateway can fetch the model's information, inspect this field, and add the `web_search` tool to `tools` only for models that accept it.